Suppose a user pastes a very long text into a Swift app and Claude rejects the prompt as too long. Under Claude for Foundation Models (beta), that rejection usually comes as a non-public error type: a general `catch` picks it up, and `localizedDescription` carries the API's message. A handler written only for Apple's context-size error misses it. Just two conditions map to that case: a request above the API's size limit (HTTP 413), or an invalid request with the word `context` in its message. The case is `LanguageModelError.contextSizeExceeded`.